**Our reps already have Salesforce open all day, so I'm honestly not sure what a Claude plugin adds. What problem is Salesforce in Claude meant to fix?**

Anthropic's stated reason for Salesforce in Claude is the time sellers lose to administrative work. According to Anthropic, sellers often spend hours of their day on meeting prep, or on follow-up after customer meetings, because they assemble information by hand from Salesforce, email, call recordings, and Slack. The information is scattered across those four places. With the plugin, Claude does that administrative work itself, and it updates Salesforce once the seller approves. The plugin was built with Salesforce and released in beta.